An Admin API key that has been disabled is an exception to what the Enable API Key endpoint can do. That endpoint, `POST /v1/organizations/api_keys/{api_key_id}/enable` in the Claude API's beta organization API, turns disabled API keys back on, but not this kind. For a disabled Admin API key, the Console is the only place where it can be turned back on.